**Q: Can model calls from Claude apps gateway to Bedrock stay on a private route? And if so, can I cut the gateway's internet egress completely?**

The first part is possible, but the second isn't. To keep Amazon Bedrock traffic off the public path, create a `bedrock-runtime` interface VPC endpoint and point the `base_url` field of the gateway's Bedrock upstream at it. An upstream is the model provider entry under `upstreams` in `gateway.yaml`, the config file of Claude apps gateway.

The identity provider (IdP) that signs developers in, such as Okta, still needs internet egress, so keep that outbound path open even after Bedrock requests go through the endpoint. This guidance comes from the worked AWS example for customer-managed infrastructure, which isn't a supported production deployment.